Two colleagues at a game studio request a cloud review of a branch that shares no commits with `main`. Tomasz gets a review covering every file in the project, while Aiko gets an error, and they wonder why.

Both ran an ultrareview in Claude Code, the cloud review started with `/code-review ultra` or `claude ultrareview`. It normally reviews the diff against a base branch, which requires a merge-base, a commit both branches share. Without one, the outcome depends on the clone. If Claude Code can verify that the clone is complete, and it has at least one branch, Claude Code falls back to reviewing every tracked file. The `Could not find merge-base` refusal appears when Claude Code can't verify completeness, and also in a repository where it can't diff every tracked file. If Aiko's clone might lack full history, she runs `git fetch --unshallow origin` and reruns the review.